The communications coordinator at a hospital network keeps poster layouts and staff-newsletter designs in standalone Claude Design. His organization uses Claude's HIPAA-ready configuration, and he can't yet bring those projects into Claude before the standalone site closes on December 14, 2026.

An owner has to act first. Organizations with the HIPAA-ready configuration can move projects from standalone Claude Design to Claude once an owner turns on both Artifacts and Design. There is a limit to check before anything moves: moved projects and design systems aren't covered under the organization's Business Associate Agreement (BAA). Protected health information (PHI) must therefore be kept out of them. For design systems in a HIPAA-ready organization, the move happens only when an Owner or Primary Owner uses "Move everything."